**I'm new to this and a bit worried. If I hook Claude up to SignNow, I have to learn special commands to get anything done, right?**

No. With the SignNow MCP server, which connects Claude to your SignNow account, you describe what you need in plain language and Claude handles the SignNow actions. It can send signature requests, create documents from templates and pre-fill them, track the status of invites, and retrieve signed files. You might, for example, ask Claude to create a document from one of your templates, fill in its fields and send it out for signature. Later you could ask about the status of that invite, or ask for the signed file.